Approving dollars and time to test latency changes on a Claude API workload says nothing about how much each task may cost once a change is adopted. Those are different questions, so a measured latency search asks both along with its plan, unless they were settled earlier. The money and time for running the comparison is the budget for measuring; the ceiling on what one task may cost is the cost limit per task.